**Common Zoom `meeting.*` events**

The `meeting.*` events listed as common in the Zoom plugin's `setup-zoom-websockets` skill number seven: `meeting.created` (meeting scheduled), `meeting.updated` (meeting settings changed), `meeting.deleted`, `meeting.started`, `meeting.ended`, `meeting.participant_joined` and `meeting.participant_left`. In the skill's Node.js example, the name of a joining participant is read from `event.payload.object.participant.user_name`:

```javascript
case 'meeting.participant_joined':
  console.log(`Participant joined: ${event.payload.object.participant.user_name}`);
  break;
```